A freelance developer, Chloé, noticed that clients running her Claude Code setup command sometimes spot a wrong answer only after everything has run. She wants a checkpoint where they can fix one setting without redoing the whole thing.

The multi-stage workflow template in the plugin-dev plugin's command-development skill includes such a confirmation stage, placed just before setup executes. The command shows a summary of all selections, then uses the AskUserQuestion tool with three options:

```markdown
Use AskUserQuestion for final confirmation:
- header: "Confirm"
- question: "Does this configuration look correct?"
- options:
  - Yes (Proceed with setup)
  - No (Start over)
  - Modify (Let me adjust specific settings)

If "Modify", ask which specific setting to change.
```

Yes proceeds with setup and No starts over. Modify covers Chloé's case: the command asks which specific setting to change. Setup then runs from the confirmed configuration.